# Questions from a gateway developer about caching and retrying MCP task calls

The answers below concern the Tasks Extension of the Model Context Protocol (MCP) as accepted in SEP-2663, created 2026-04-27. Its status is Final, it serves as a historical record, and the current MCP specification takes precedence. A task is an asynchronous handle that a server may return for `tools/call`.

**Can a gateway replay `tasks/get` after a timeout?**
Yes. The method only reads and is idempotent, so a gateway or any other layer can replay or cache it safely.

**Where do writes go?**
Write semantics are confined to `tasks/update`, along with their eventual-consistency window. The safe-to-replay property is stated for `tasks/get`.

**Could a `tasks/get` request be carrying the client's answers to a task?**
Not in the accepted design. Earlier drafts allowed `inputResponses` on `tasks/get`, so that submitting and observing took a single round trip. The idea was dropped partly for the sake of intermediaries, which would have found reads harder to cache or deduplicate. A retry could also have submitted the responses a second time, and reads would have had to share the eventual-consistency model of writes.

**A `tasks/get` that follows `tasks/update` or `tasks/cancel` shows no change. Is the gateway at fault?**
Not necessarily. Both of those methods are eventually consistent, so their effect may lag behind the acknowledgment. The design tolerates the lag because what the client does next is not contingent on their results. It can go on polling in either case.

**Does the same lag apply to a newly created task?**
No. Task creation differs from update and cancel in being strongly consistent.